A PreToolUse hook in Claude Code is a command that runs before a tool call and can block that call before it executes. The hook receives the tool name and the tool's input as JSON on stdin. It reports its decision through its exit code, which determines what happens next; exit code 2 is the one that blocks the action.